**Duplicate tool results are harmless to the call**

A second tool result for the same call has no effect on that call in a Claude Managed Agents (beta) session with async tools, which makes resending safe. An unsent result is the real problem, because the call goes on waiting until a result reaches it. When the request that carries a `user.custom_tool_result` fails with a network error, a 429 or a 5xx status, the client should send that result again.